Structure-predictor confidence is not affinity, and reference proteins that survived development do not validate any cut-off. Proteins used as negative controls are presumed non-binders, and the constructs put through the screen differ from the marketed formats. Whenever back-test numbers are passed on to someone else, these four caveats should go with them, according to `binder-gauntlet/backtests.md`, the back-tests page of Anthropic's Binder Gauntlet guide for de novo binder design.